`MAX_AGE_SECONDS` in `src/route-signature.ts` is the value to raise when agent runs in the Linear × Claude Managed Agents bridge quickstart last longer than 24 hours. The text signed for the route signature, `linear_route_sig`, includes an issued-at time, and the bridge refuses any route older than 24 hours. That expiry keeps a route whose delivery keeps failing from staying live with no end. The cost is that an agent run exceeding the limit loses its reply.